**First time using `invoke_model`. I expected Claude's answer right on the response object, but I can't spot it. How do I dig it out?**

It's inside the response's `body`, which you read and then parse as JSON. Boto3's `invoke_model` on Amazon Bedrock works with JSON in both directions: the request body goes in as a string made by `json.dumps(...)`, and the reply comes back out through `json.loads`.

```python
import boto3
import json

bedrock = boto3.client(service_name="bedrock-runtime")
body = json.dumps({
    "max_tokens": 256,
    "messages": [{"role": "user", "content": "Say hi"}],
    "anthropic_version": "bedrock-2023-05-31",
})
response = bedrock.invoke_model(body=body, modelId="global.anthropic.claude-opus-5-6")

response_body = json.loads(response.get("body").read())
print(response_body.get("content"))
```

Claude's output is under the `content` key. This example calls Claude Opus 5.6, a Covered Model whose data retention requirement you need to meet first.